**Q: If I set `commands` in my Claude Code plugin's manifest, that turns off the normal `commands/` folder, doesn't it?**

No. A custom value supplements the default `commands/` directory and does not replace it. The `commands` field in `.claude-plugin/plugin.json` names additional directories or files containing command definitions. It accepts a single string, such as `"./custom-commands"`, or an array of strings, and its default is `["./commands"]`.

```json
{
  "commands": [
    "./commands",
    "./admin-commands",
    "./experimental-commands"
  ]
}
```

The manifest reference in the plugin-dev plugin gives three uses for the field: organizing commands by category, keeping stable commands apart from experimental ones, and loading commands from shared locations.